**Q: I've collected results from each index inside my Retriever's `search()` method. What's supposed to happen between that and the return statement?**

That gap holds the merge logic. In the Python `Retriever` class from the multi-index RAG pipeline in Claude Academy's course on Claude with Google Cloud's Vertex AI, it runs in four steps:

1. It tracks each document's rank across all the search results, in `doc_ranks`.
2. It calculates a Reciprocal Rank Fusion (RRF) score for each document with `calc_rrf_score`. RRF combines rank positions instead of raw scores.
3. It keeps the documents that score above 0.
4. It returns the top-k documents, sorted by combined score.

A higher combined score marks a more relevant text chunk, and `k` is the `search()` parameter that sets how many documents come back.